**What executes an agent's tool calls when you self-host with Compose**

An agent's tool calls, on a Docker Compose installation of self-hosted Claude Managed Agents, execute in containers on the very machine that runs Docker. For that reason, pick a host with nothing on it that needs protection. Two sessions do not share a sandbox container, since every session gets its own. The components responsible for this are the stack's workers, which Compose starts together with the server and its PostgreSQL database.